The `async_tools` setting on a Claude Managed Agents session controls whether the agent can keep working while tool calls run. It is create-only: no session update turns async tools on or off. Omitting the field means `{"type": "disabled"}`. Passing `null` doesn't act like omitting it and returns a 400 error.